An operations manager at a design agency has encouraged the staff to take Claude Academy courses, and now the director wants to know who has signed up for what. Asking each person individually would take days, so the manager looks for a way to get the list programmatically.

The Claude API has an endpoint for this, List Academy Enrollments. It lists the Academy Enrollments of an organization's members, which makes it the place to see course participation across the whole agency. The request uses the GET method:

```
GET /v1/organizations/academy/enrollments
```

Its documentation is the Academy page in the beta organization section of the Claude API reference, at `https://platform.claude.com/docs/en/api/beta/organization/academy`. The manager can pass that address and the path to whoever writes the agency's internal scripts.